**I tune `budget_tokens` per request depending on difficulty. It's just a parameter, so why would my prompt cache care?**

On the Claude API, the thinking settings and the effort level form part of the prompt itself, so altering them alters what the cache has to match. If `thinking.type` or `budget_tokens` differs from one request to the next, cached messages miss. Cached tools and the system prompt can miss too, depending on the model.

The safe planning assumption is that any change to the thinking type, the thinking budget or the top-level effort invalidates the entire cache. For steering that leaves the cache intact, add guidance to the latest user message or append per-message effort; both keep tools, system prompt and messages cached.